**Python, Messages API, text editor tool. Shortest code from response to something I can send back?**

Loop over `response.content`, pick the blocks whose `type` is `"tool_use"`, run your handler on each, and wrap the output in a `tool_result`:

```python
for content in response.content:
    if content.type == "tool_use":
        result = handle_editor_tool(content)

        tool_result = {
            "type": "tool_result",
            "tool_use_id": content.id,
            "content": result,
        }
```

Here `handle_editor_tool` is your own function that performs the `view`, `str_replace`, `create` or `insert` operation. The type check skips any `text` block in the same response, and `content.id` ties the result to the call that asked for it. Send the `tool_result` to Claude inside a `user` message. The tool type for Claude 4 and later models is `text_editor_20250728`.